Wen writes the backend for a library's catalogue agent. Her loop remembers only the most recent tool request in a single variable, so at a pause she can't reliably tell which requests still need an answer.

Claude Managed Agents names them for her. When a session idles with `stop_reason.type == "requires_action"`, the field `stop_reason.event_ids` lists the custom-tool-use events that are waiting. Each call's name and input arrived earlier on its `agent.custom_tool_use` event. The Claude Cookbook's MongoDB Atlas fraud-review loop therefore stores every such event in a `pending` dict keyed by `ev.id` and looks up each listed call. In Python, with `stream` as the session's event stream:

```python
pending = {}
for ev in stream:
    if ev.type == "agent.custom_tool_use":
        pending[ev.id] = ev
    elif ev.type == "session.status_idle":
        stop = getattr(ev, "stop_reason", None)
        if stop is not None and stop.type == "requires_action":
            for event_id in stop.event_ids or []:
                call = pending.get(event_id)
```